Early in a session, a data-analysis assistant told claude-opus-5-6 to report all figures in euros and set an effort level for harder questions. After the history was summarized, the developer finds that neither setting is in force.

Both were sent in mid-conversation system messages, which are `role: "system"` entries inside `messages`. When Claude API compaction (beta, header `compact-2026-09-04`) covers turns containing such entries, it summarizes them with everything else. Their text instructions and per-message effort levels stop applying at that point.

Tool changes in those messages are different: they can carry over when the `inline-tools-2026-09-15` beta header is used. For the currency rule and the effort level, the developer has to state them again. She puts them in a new `role: "system"` message directly after the `user` message of her next request, behind the compaction block and any turns she kept.